`irac-sessions/` and `writing-feedback/` are the folders where the law-student plugin in Anthropic's claude-for-legal repository saves feedback. Each is organized by student:

```
irac-sessions/
└── [student]/
    ├── [date]-[topic].md
    └── tracker.md
writing-feedback/
└── [student]/
    ├── [date]-[assignment].md
    └── tracker.md
```

The dated files hold feedback from individual sessions, named by topic for IRAC work and by assignment for writing. The `tracker.md` file in each student folder is for cross-session pattern tracking.